Macaly Cloud, a Claude marketplace plugin for building websites and web apps, stores and manages data in a persistent database. Its listing gives customer records, form submissions, bookings and inventory as examples of that data. Apps built with the plugin can also have user accounts and sign-in, can let people submit and update information, and can keep that data available across visits.